**Q: I've been burned by integrations that looked great in the demo and quietly fell over six months later. Does Claude for Manufacturing's custom-connector skill say anything up front about the downsides of an approach?**

It is written to. The `custom-connector` skill considers a system through an access ladder of seven tiers, from a vendor MCP server at the top to a scheduled export contract at the bottom. At every rung, the skill tells Claude to state three things plainly: what the customer gets, what it costs, and how it will eventually break. Its quick-start list ends on the same point with the line "Say how it will break, while the customer is still listening."